Tool search, a Claude API server-side tool that discovers and loads tool definitions on demand, is recommended when any one of five conditions holds. The application has 10 or more tools. Its tool definitions take up more than 10k tokens. Tool selection accuracy drops as tools are added. It aggregates multiple MCP servers, reaching 200+ tools. Or its tool library grows over time. Meeting a single condition is enough reason to adopt it.